# Linked billing on Claude Platform: what it is and who can offer it

Linked billing shifts the cost of Claude usage from a product's developer to the product's customers. When a customer uses Claude inside your product, that usage is paid for through the customer's own Claude organization. The arrangement begins with a one-time step: you register the product as an OAuth app in the Claude Console. No customer can link before that setup has been done.

The feature is in beta on the Claude API, under the beta header `user-profiles-billing-2026-10-01`. The header isn't needed on all of your traffic. Only requests that send `billing_policy` have to include it.

Underneath Linked billing is Claude Platform OAuth, which Anthropic classifies as a Beta Service, meaning prerelease software. During the beta its endpoints, parameters, and behavior can change, and it might not be suitable for production use.

Two conditions determine whether you can set the feature up. The first concerns how your own organization is billed: it must pay Anthropic directly for API usage, either with prepaid credits or by invoice. If a cloud marketplace bills your organization, you can't charge customers through Linked billing. The second concerns the person doing the work, who needs the Admin role in the Claude organization for each setup step, from creating the app through configuring its authentication.